Tier 1 in the customer-research skill of Anthropic's customer-support plugin is "Official Internal Sources", the tier marked as highest confidence among the five that Claude searches. It has three parts. The knowledge base, if one is connected, supplies product docs, runbooks, FAQs and policy documents. Cloud storage holds internal documents, specs, guides and past research. The internal-facing product roadmap provides feature timelines and priorities.